**Q: If I connect HealthEx to Claude, is it all-or-nothing access that I'm stuck with afterward?**

It isn't. HealthEx, the connector that lets Claude work with your personal health records, uses a privacy-first, minimum-necessary access model. In practice, data is retrieved only when it's requested, and every access is governed by explicit consent that is scoped to the task. You also keep control after setup. At any time you can look at the permissions you've granted, narrow them, or revoke them. These rules apply to all users of the HealthEx connector.